The setting rules of Claude Tag read-only mode apply in four places: channels, group direct messages, workspaces, and the Slack defaults, which are Claude Tag's **Slack** page in claude.ai. While the mode is on, two settings are refused with no exception listed. One is `enabled`, which says whether Claude is on, and the other is the guest policy, `guest_policy`. These rules govern manual changes in claude.ai and Slack. The Claude Tag API is in beta and is available only to Claude Enterprise organizations.